Dana builds usage dashboards for a consulting firm on a Zoom Pro plan. Her reporting jobs stay under the per-second ceiling, yet they stop working late in the day, and she suspects a second cap.

The Zoom plugin in Anthropic's knowledge-work-plugins repository has a rate limiting guide that shows one. For the main Zoom REST API, it lists Heavy requests at 1/sec and 1,000/day on Free, 10/sec on Pro and 40/sec on Business+ (Business, Education, Enterprise and Partners accounts). Resource-Intensive requests are limited to 10/min and 30,000/day on Free, 10/min on Pro and 20/min on Business+.

On the two paid tiers, Heavy and Resource-Intensive requests share a combined daily limit: 30,000/day on Pro and 60,000/day on Business+. Dana should add up both categories across her jobs and keep the total within 30,000 per day.